# Decision guide: when a Zoom integration on Linux calls for raw audio capture

The Zoom plugin for Claude is a partner-built plugin in Anthropic's knowledge-work-plugins GitHub repository. It is meant for planning, building and debugging Zoom integrations. Among its Video SDK skill files is a Linux example titled "Raw Audio Capture (Linux)", which gives a short rule for choosing that pattern.

**Does the integration have to turn speech into text?** This is transcription, the first use that the example names for raw audio capture.

**Does it have to work out who spoke when?** Separating a recording by speaker is called diarization, and it is the second use listed.

**Does it have to analyze the audio itself?** Audio analytics is the third use listed.

A yes to any of these three questions matches a case in which the example says to use raw audio capture.

**Is a minimal starting point what the project needs?** The example recommends the pattern "when you need a minimal starting point for audio capture and downstream analysis." Downstream analysis means the processing that happens after the audio has been captured, such as the three uses above.

**Is the choice of Zoom product still open?** The plugin's README describes slash workflows, implemented as skills under `skills/`, that cover earlier or neighboring decisions. The `/start` workflow takes a Zoom app idea and routes it to the right product and build path. The `/build-zoom-bot` workflow is for building bots, recorders and real-time meeting processors.

The example is stored at this path in the repository:

```
partner-built/zoom-plugin/skills/video-sdk/linux/examples/raw-audio-capture.md
```